In External Storage responses from the Admin API, `grant_required` marks a 400 error about Anthropic's approval for customer-owned storage, part of Enterprise Frontier Safeguards (beta). That approval can cover a whole organization or only chosen workspaces. On attach, the code in `error.details.error_code` means the workspace isn't covered, and the request changes nothing. Register and activate can return `grant_required` as well. Those steps involve no workspace, so their message refers to the organization's approval.